**My understanding is that the partial protocol files stay on disk after the clinical-trial-protocol skill merges them in Step 5. Is that right?**

Yes. Step 5 of the clinical-trial-protocol skill, found in the anthropics/healthcare GitHub repository, preserves all three section files that it combines into `waypoints/protocol_complete.md`. The first, `waypoints/02_protocol_foundation.md`, covers Sections 1-6 and comes from Step 2. Next is `waypoints/03_protocol_intervention.md`, which covers Sections 7-8 and comes from Step 3. Finally, `waypoints/04_protocol_operations.md` covers Sections 9-12 and comes from Step 4. After concatenation, the `waypoints` folder therefore contains these three partial files as well as the merged 12-section protocol.